**Refresh token: why a back end would hold one**

A refresh token gets a Linked billing back end new access tokens for a customer, with no need to ask that customer to approve again. Linked billing is a Claude Platform beta. The refresh token is useful because a customer's access token expires within 1 hour. Not every app needs one: if your back end bills only with the operator service account's own credential, leave the app's **Offline access** setting off.